**Q: My cancellation function only returns true or false. Must I rewrite it to return a polished message before Claude can use it as a tool?**

A boolean was enough in the Claude Cookbook recipe "Creating a customer service agent with client-side tools" (April 3, 2024; `anthropic` Python SDK, model set to `claude-opus-5-5`). Its simulated function is:

```python
def cancel_order(order_id):
    # Simulated order cancellation
    if order_id in ["O1", "O2"]:
        return True
    else:
        return False
```

For order O1, the sample output printed the tool result as `true`. The code converts the value with `str(tool_result)` and sends it back in a `tool_result` block, which carries a tool's output to Claude. Claude wrote the customer's message from that alone: "Based on the confirmation received, your order O1 has been successfully cancelled. Please let me know if there is anything else I can assist you with."